Access Transparency requests go through the organization's Anthropic account representative. The same contact answers whether the feature is already enabled. It is offered to eligible customers, with eligibility described in the contract terms or explained by the representative. Once enabled, it records each human view of covered content by Anthropic personnel in the Compliance API Activity Feed, and it cannot be turned off in the Claude Console or through the API.